`disableDesktopLocalSessions` is a managed setting that turns off Code sessions running on the device in Claude Desktop. SSH sessions to other hosts and cloud sessions remain available. It takes the JSON boolean `true`, is read from managed settings only, and requires Claude Desktop v1.37937.0 or later. With server-managed settings, it has to be set both there and on the computer.

```json
{ "disableDesktopLocalSessions": true }
```